**I'm new to this, so bear with me. If I have the Paperform plugin in Claude and just describe the survey I want, does it go live the moment it's built?**

No, publishing waits for your confirmation. The Paperform plugin for Claude handles this kind of request with a skill called `build-a-form`. As the plugin's marketplace listing describes it, the skill builds a new Paperform form from your description, refines it, publishes it after confirmation and then shares the live link. It is meant for requests phrased like "make me a form" or "build a survey". The order is description, build, refinement, your go-ahead, publication, and finally a link to the live form.